A mobile developer wanted an assistant to change her code for her, but only if the change arrived fast enough not to break her concentration. Philipp Spiess, a software engineer at Sourcegraph, described response delay, or latency, as the obstacle in Anthropic's case study about Cody, Sourcegraph's AI coding assistant. "Before, no model offered the latency required to make code edits," he said. He predicted that this would change: "Our users will soon have the ability to reliably generate code changes, especially with the Claude 3 Haiku model." The case study described Claude 3 Haiku as Anthropic's fastest model. At the time Spiess spoke, Sourcegraph was prototyping features for this use case, so his statement was a forecast about Cody and did not describe a finished feature.